**A session is not its creator**

Dev, who builds the internal developer portal, has a shortcut in mind. When a Claude Code session calls the portal and the request names an engineer, he'll sign the caller in as that engineer.

He should drop the shortcut. In a Claude Code self-hosted environment (public beta on Team and Enterprise plans), the JWT in `CLAUDE_CODE_SESSION_ACCESS_TOKEN` identifies the user or service identity that created the session. It is not equivalent to that creator logging in directly. The token sits in an environment variable inside the session, so any code Claude runs can read and present it, and so can any tool or MCP server the session starts. A valid token doesn't prove which process on the runner host sent it.

Dev instead verifies the token, reads the creator from `act.sub`, and issues credentials scoped to what one coding session should reach.